Systems administrator Yuki is preparing a fresh virtual machine with a tight outbound firewall. It will host the gateway for her company's Claude Code sessions, and she needs to know which Anthropic addresses installation and updates reach.

For the self-hosted Agent Proxy, the download path is separate from the calls the running proxy makes. On a VM and in Kubernetes, the proxy's own Claude Code downloads the proxy's binary from the Anthropic API. On a VM, that Claude Code is installed and updated from `claude.ai` and `downloads.claude.ai`, so Yuki's machine needs to reach both of those as well as the Anthropic API. After she adjusts the rules, the proxy's `doctor` command helps confirm them, because it also checks that it can reach `downloads.claude.ai`.